Switching to a different Claude model does not remove the ability to estimate a Messages API prompt's size on six platforms, since each of them covers all models. Two are on AWS: Amazon Bedrock and Claude Platform on AWS. Two are on Google Cloud: Claude Models on Google Cloud in its Anthropic managed and Google managed forms. Microsoft Foundry and the Claude API complete the six. The capability they share is token counting. Amazon Bedrock (bedrock-runtime), with support for four models only, is the exception.